An organization's **Policy for new workspaces** on Claude Platform is enforced by refusal. If a request to create a workspace breaks the policy, Anthropic refuses it, and the same holds for a request to change a workspace. The policy is part of Enterprise Frontier Safeguards, which is in beta, and can require things such as customer-owned storage or a customer-managed key.